**Troubleshooting: web searches and MCP calls are missing from my worker's egress logs**

*Covers Claude Managed Agents (beta) with a self-hosted sandbox.*

**Symptom.** The agent searches the web and calls MCP (Model Context Protocol) tools successfully, yet the hosts running your worker record no such traffic. Tightening the firewall on those hosts doesn't affect the calls.

**Cause.** A self-hosted sandbox moves only part of the work to your machines. Claude stays on Anthropic's side and determines which tool to call next. The worker, a program you run, executes the bash and file tool calls, sends each result back, and may also serve custom tools. Two kinds of call never pass through it:

- **Web search and web fetch** execute on Anthropic's side, outside the sandbox. The same is true in a cloud environment, where Anthropic runs the sandbox.
- **MCP servers** are contacted by Anthropic, not by the worker.

**What your firewall does govern.** Your own network policy sets the network reach of a self-hosted sandbox, and the worker hosts' network limits are yours to operate. That covers bash, the file tools and worker-served custom tools, which run inside your network and can therefore reach services that aren't publicly routable. In a cloud environment, the equivalent control is the set of network rules on the environment.

**Related symptom.** A private MCP server doesn't become reachable just because a worker sits next to it. An MCP tunnel provides the route, with either environment type. MCP tunnels are in research preview, require an access request, and are offered on the Claude API but not on Claude Platform on AWS or Claude Models on Google Cloud (Anthropic managed).